**Output template of `/vendor-review`**

`/vendor-review`, in the Operations plugin of Anthropic's anthropics/knowledge-work-plugins repository, writes its result from a Markdown template. The header gives the vendor name, the date and the review type, which is New, Renewal or Comparison. A summary holding a 2-3 sentence recommendation comes first, then sections for cost analysis, risk assessment, strengths, concerns, recommendation and negotiation points.

```markdown
## Vendor Review: [Vendor Name]
**Date:** [Date] | **Type:** [New / Renewal / Comparison]

### Summary
[2-3 sentence recommendation]
```